Multiome work with scvi-tools needs MuData support, and `pip install scvi-tools mudata muon` supplies it. Spatial analysis calls for a different set of packages, `pip install scvi-tools scanpy squidpy`, run inside a Conda environment created with `conda create -n scvi-spatial python=3.10` and entered with `conda activate scvi-spatial`. These are Option 4 and Option 3, respectively, of `environment_setup.md` in the scvi-tools skill of Anthropic's Bio-Research plugin.